An IT administrator at a logistics company has searched his organization's settings for a switch that would let teams label Claude spend by cost code, and he can't find one.

No such switch exists. Tags on projects, chats, and sessions are available on Claude Enterprise plans and are on automatically for eligible organizations. To get started, an owner creates a tag.

What he should check is eligibility. Tags aren't available to organizations with any of these:

- A HIPAA configuration
- Customer-managed encryption keys (CMEK)
- Zero data retention (ZDR), including ZDR for Claude Code
- Minimal data retention
- FERPA
- Access Transparency
- Data stored outside the US

They also aren't available to organizations that route Claude Desktop through their own model provider. If his company is on Claude Enterprise and none of these apply, tags are already on.